**`stop_reason` as the loop condition in manual tool handling**

`stop_reason` decides whether a hand-written Claude API tool loop goes round again. Once your `tool_result` blocks are sent, Claude draws on them to continue, and the new response can itself request more tools. Read the field on every response: a value of `tool_use` means run the requested tools, send the results, and check again. Other values mean the run-and-send steps are not repeated and the response is handled according to that stop reason.